**Q: Would staying on Claude Sonnet 5 save us money compared with the later Sonnets? Older is normally cheaper.**

Not on input or output tokens. Claude Sonnet 5, Claude Sonnet 5.5 (the previous Sonnet, still served) and Claude Sonnet 5.6 (the current Sonnet) are each priced at $2 per million input tokens (MTok) and $10 per million output tokens. Their limits match as well: a 1M context window and 128K max output on all three.

One line of the price list did move. Sonnet 5.5 set cache reads, meaning prompt tokens served from the prompt cache, at $0.10 per MTok, and that was the only price it changed from Sonnet 5. Sonnet 5.6 keeps cache reads at $0.10. Cache-read prices differ by model, so don't apply that figure to other Claude models.